Reading Security posture activities in chronological order from a chosen starting moment takes two query parameters on the Compliance API Activity Feed (`https://api.anthropic.com/v1/compliance/activities`). One gives the earliest creation time to include, and the other puts the oldest results at the front. In a `curl -G` command, where each parameter gets its own `--data-urlencode`, they appear beside `limit=5000`:

```bash
--data-urlencode "created_at.gte=2026-10-20T00:00:00Z" \
--data-urlencode "order=asc" \
--data-urlencode "limit=5000"
```

The starting moment is `created_at.gte`, and the sort direction is `order=asc`.